**Q: I thought the quote-build skill in the Claude for Manufacturing plugin won't do anything until an intake form exists. So typing a quick request in chat is pointless?**

A: That's mistaken. The skill tells Claude that a missing intake form is not a reason to build nothing. "Price 250 of PN-4402-A" in conversation counts as a minimal intake: the user has stated part and quantity, and everything else is null and goes on the missing register, the list of what is still unknown. The cost buildup is made from the highest material price preference available and labelled as such. With only standard cost on hand, that is the third preference. The skill's reasoning is that a buildup with a labelled weaker basis is what the estimator asked for, while stopping on the missing form hands back nothing.